A doctoral student in oncology suspects that the mix of cells around a tumor, and how those cells are arranged, relates to how long patients live. To test the idea she needs cell counts, a view of the spatial layout, and a comparison across a group of patients.

Owkin's listing in the Claude marketplace describes a use for each step. It says researchers can use HistoPLUS, the agent currently powered by the Owkin connector, to do three things: quantify distinct cell types, analyze complex spatial tumor microenvironments, and validate hypotheses through cohort-level survival analysis. HistoPLUS works from H&E slides in the TCGA database.

Going by Owkin's description, she could use HistoPLUS to quantify the cell types she cares about, analyze the spatial tumor microenvironment, and then check her hypothesis with survival analysis at the level of the whole cohort.